**Which Claude Code providers offer a guided setup**

An interactive setup wizard exists in Claude Code for Amazon Bedrock and for Google Cloud's Agent Platform. Someone used to that guided flow who moves to an Azure resource will not find an equivalent, and instead supplies the configuration through environment variables such as `CLAUDE_CODE_USE_FOUNDRY` before starting the CLI. Among these three providers, the one without a wizard is Microsoft Foundry.